Every night, a script at a recruiting software company fetches each client's record from Claude Platform one by one to see whether Anthropic has limited or stopped service for any of them. Each client has a user profile, the record that represents an end customer, and the loop grows slower as clients are added.

Claude Platform offers two ways to check for enforcement actions, which are restrictions or bans that Anthropic places on a user profile. Retrieving a single profile with `GET /v1/user_profiles/{id}` suits a question about one client, such as a support ticket. For the nightly sweep, the better fit is to list user profiles with both of these filters:

```
enforcement_status[]=restricted
enforcement_status[]=banned
```

That filtered list returns every user profile with an open action. The script should continue requesting pages until `next_page` is `null`.